**Can I archive a Managed Agents environment for a while and restore it later?**

I'd like to pause an environment over the holidays so nobody starts new work on it. I figured archive works like it does in email, where you can always pull things back out.

**Answer:** Don't use it as a pause, because Claude Managed Agents (beta) has no unarchive. Archiving is a terminal state for an environment, the configuration template that sessions reference through `environment_id`. The call is:

```
POST /v1/environments/{id}/archive
```

Afterwards the environment is read-only. Sessions that already exist continue, while new sessions cannot reference it. That suits permanent retirement: you block new use without interrupting sessions in progress. If you archive it now, sessions created after the holidays will need a different environment.